An attorney onboarding a colleague wants to explain what happens once the setup questions end. In Anthropic's product-legal plugin, from the claude-for-legal repository, the cold-start-interview skill lists five closing steps for Claude after it writes the practice profile.

1. Show the calibration table, learned from past reviews, and ask whether it matches the user's sense of what blocks and what doesn't.
2. Prompt the user to connect a research tool so that citations can be verified.
3. Propose a first task: "What's on the launch calendar this week? Let me take a first pass."
4. Offer the launch-watcher agent, which watches the launch tracker and flags items that look likely to need review.
5. Explain how to change the configuration: edit the file, run `--redo`, or run `--check-integrations`.